# Choosing scopes and a client type for Tunnel OAuth configuration

When an MCP server is connected to Claude Enterprise through an MCP tunnel with the **Tunnel OAuth configuration** connector setting, the OAuth client comes either from dynamic client registration, where Claude registers at the authorization server's registration endpoint, or from your own OAuth client. The scopes you need help decide between them.

**What do you want Claude to request?** Write the list for **Requested scopes**, with spaces between entries, for example `openid docs:read docs:write offline_access`. Claude asks for these at sign-in. If the authorization server's metadata lists `offline_access`, add it so members stay connected.

**What would dynamic registration register?** Look at the MCP server's `401` response first, because Claude registers the scopes named there. When the response names no scopes, Claude falls back to `scopes_supported` in the MCP server's protected-resource document.

**Is every requested scope in that registered set?**

- If so, dynamic client registration can work. Fill in **Registration endpoint (optional)**, which it requires, with a URL on the authorization server route's tunnel hostname, such as `https://auth.abc123.tunnel.anthropic.com/oauth/register`.
- If even one is missing, use your own OAuth client and leave the registration field blank.

In both cases **Token endpoint** takes an `https://` URL like `https://auth.abc123.tunnel.anthropic.com/oauth/token`.

**When must you decide?** Settle this before the Owner clicks **Add**. The entered values can't be edited later. A correction requires removing the connector and adding it again, and removal makes every member reconnect.